On a build machine that has run out of disk space, an operations engineer named Kenji sees a Claude Code helper get an error when it tries to message another. He wonders whether the note went through anyway. It didn't.

In Claude Code's agent teams (experimental, enabled with `CLAUDE_CODE_EXPERIMENTAL_AGENT_TEAMS=1`), each agent's mailbox is a JSON file:

```text
~/.claude/teams/{team-name}/inboxes/{agent-name}.json
```

A message counts as sent only when the write to the recipient's file succeeds. This holds for plain text and for protocol messages such as plan approvals or shutdown requests. If the disk is full or the directory isn't writable, the sender gets an error and nothing is sent.

On reading, Claude Code validates every entry. It reports entries that don't match the message format as errors and removes them, while still delivering the valid messages.